**How do I look around and walk through the simulated room on Apple Vision Pro in Claude Code Desktop?**

*And how do I get back when I'm lost?*

The iOS Simulator pane (public beta, macOS, Claude Desktop v18.35363.0 or later for visionOS) offers three input methods.

To look around, click an arrow on the **Look** pad beside the screen, right-drag or **Control**-drag on the screen, or press **Option** with an arrow key.

To move forward, back, or sideways, click an arrow on the **Move** pad, scroll on the screen, or press **Option+Shift** with an arrow key.

Keyboard shortcuts work after you click the screen. The **Reset view** arrow, located between the **Look** and **Move** pads, restores the starting view.